**I want my Claude Managed Agents container to install packages, talk to its MCP servers and call one API of ours, and nothing more. What does that config look like, and must I fill in every field?**

Use the `limited` network policy on the environment, which blocks egress unless you opt in:

```json
{
  "networking": {
    "type": "limited",
    "allow_package_managers": true,
    "allow_mcp_servers": true,
    "allowed_hosts": ["api.example.com"]
  }
}
```

Replace `api.example.com` with your API's host. You do not need every field: `allow_package_managers`, `allow_mcp_servers` and `allowed_hosts` are all optional. Your case happens to use all three, but an agent with no MCP servers could drop `allow_mcp_servers`, for example. The two boolean fields are `false` when omitted.